Several topics around agent skills in the Model Context Protocol (MCP) cut across group boundaries. Skill activation and server metadata consumption involve the Agents IG, progressive disclosure patterns involve the Progressive Disclosure WG, and registry schema changes together with skills discovery and distribution involve the Registry WG. Coordinating with those three groups on these cross-cutting concerns is in scope for the Skills Over MCP Working Group.